**How the Claude Code VS Code extension chooses a starting permission mode**

A permission mode sets which actions Claude can take without asking you first. When you open a new conversation in the Claude Code VS Code extension, the extension checks four sources in order and uses the first one that applies.

1. The `claudeCode.initialPermissionMode` setting in your VS Code user or remote settings.
2. The mode you last picked from the mode indicator at the bottom of the prompt box, provided it was Manual, Accept edits, or Auto.
3. `permissions.defaultMode` from managed settings or from `~/.claude/settings.json`.
4. The built-in default for your plan, provider, and organization settings.

The first source pins the mode. It takes `default`, `manual`, `acceptEdits`, `plan`, or `bypassPermissions`. The value `auto` is not accepted there. A developer who wants conversations to begin in Auto leaves the setting unset and chooses **Auto** from the indicator one time, after which the second source supplies it.

The second source has a gap by design: a choice of Plan or Bypass permissions lasts for the current conversation only and is not carried into the next one.

Project files are absent from the list. The extension never consults a project's `.claude/settings.json` or `.claude/settings.local.json` when deciding the starting mode, so a `defaultMode` committed to a repository has no effect on it.

One setting shortens the list. When `claudeCode.claudeProcessWrapper` is set, the third and fourth sources drop out. Those conversations begin in Manual, the mode that asks before most file edits, shell commands, and network access, unless `claudeCode.initialPermissionMode` or your last indicator choice sets something else.